`voyage-multimodal-3.5` is the Voyage AI embedding model to choose for text, images, and video. An embedding is a numeric vector that lets an application measure semantic similarity. A separate Voyage AI model, `voyage-context-4`, addresses a different need: it is the choice for chunk-level and document-level retrieval, where a chunk is a piece of a larger document. Both come from Voyage AI by MongoDB, one of the providers available to Claude developers given that Anthropic does not offer its own embedding model.